**Q: I assumed the portfolio rebalancing in Anthropic's financial services guide is a periodic review, like once a quarter. True?**

No. Anthropic's financial services guide to building autonomous AI agents describes risk assessment and rebalancing as continuous, with 24/7 portfolio monitoring. Amazon EventBridge triggers Claude's analysis when market events or client changes occur, and thousands of scenarios are evaluated using Monte Carlo simulations.

When Claude explains its recommendations, it considers tax implications, transaction costs and client constraints. In the guide's design those constraints are stored in RDS, while audit trails are maintained in Amazon S3.